Curious about the string `eyJwYWdlIjogM30=` in a server's reply, Mateo decoded it and thought he recognized a page number. His plan is to edit the number, re-encode the string and jump ahead in a long list of resources without fetching the batches in between.

That string is a pagination cursor in the Model Context Protocol (MCP), a token representing a position in a result set, and the shortcut is not allowed. Under specification version 2026-07-28, clients MUST treat cursors as opaque tokens. They must not make assumptions about cursor format, and they must not attempt to parse or modify cursors, even when the contents look readable. Mateo's client should take the `nextCursor` value from each `resources/list` response and send it back untouched as `params.cursor`, advancing through the list one server-issued cursor at a time.